The same disk alarm went off again and again this week, and Omar, a site reliability engineer, never had to do more than acknowledge it. He wants the handoff to push for a change. In the `oncall-handoff` report template of Anthropic's claude-tag-oncall plugin, a monitor that fired repeatedly with nothing actionable gets a proposal in the verdict column of the alerts table, not a section of its own. The proposal is to tune it (saying to what), re-route it, convert it to a ticket, or delete it. Each proposal names its kind: **coverage** (a human noticed something no rule watched), **late** (the rule fired long after onset), or **noise** (fired repeatedly, ignored). The postmortem skill uses the same taxonomy for detection gaps. Omar's alarm is noise.